**Keeping a forked skill out of the background in Claude Code**

A skill author who does not want a forked skill to run in the background has needed an explicit opt-out since Claude Code 2.1.218. That version made background execution the default for any skill declared with `context: fork`. Each skill opts out individually, so the choice for one skill leaves the others on the default. The line that opts a skill out is `background: false`.